# Questions and answers: what Claude Cowork added for teams at HubSpot

The answers below report what HubSpot leaders said in a Claude customer Q&A.

**Was Cowork HubSpot Marketing's first contact with Claude?**
No. According to Chloe Tambe, Director of AI Transformation, the team was already an extensive user through individual chats, shared projects, artifacts and integrations. When Cowork arrived, trying it was never in doubt, and the question became "how fast can we go further?"

**Does someone have to be online for work to happen?**
Tambe said Cowork can schedule and run tasks even when people are offline. That automation appeals to a team of hundreds of marketers with a real administrative load, because it takes busywork away and leaves them to concentrate on marketing.

**What did access to files make possible?**
Oscar Estrada, Senior AI Creative Technologist, runs a dashboard of the AI video tools that his team is piloting. It is a Claude artifact populated from a JSON file of entries and metadata, and a Claude skill updates it periodically with information from notes, meetings and web sources. He called file system access and sub-agents key to keeping that file up to date.

**Why run several agents at once?**
Sejal Parikh, Staff Product Manager, recommended parallel agents for heavy lifting because they save time and keep one's own context window clean. People and agents on her team pull from one repository of customer insights, decisions, data analysis, RFCs and key Slack threads.

**How much can be built in one session?**
Tim B., Principal AI Technical Specialist, produced the blog team's AI enablement hub, with walkthroughs, prompt frameworks, Loom tutorials and polished UI, using skills developed in a single Cowork session. The artifact was built on HubSpot's enterprise plan, gated to HubSpot by default. He put V1 at about 3 hours, against the usual weeks.